`its marketplace entry path does not stay inside the marketplace directory` and `Plugin source path refused` are two Claude Code messages that a URL-based plugin marketplace produces when an entry's `source` is a relative path such as `./plugins/my-plugin`. The first appears when someone tries to install the plugin. The second appears when a plugin that is already installed fails to load. A URL-based marketplace is one added by its `marketplace.json` address, and Claude Code downloads only that file.